**Finding which managed settings document is broken in Claude Code**

To locate an unparseable policy document, read the start of the error line. A Windows registry value appears as `Registry: HKLM\SOFTWARE\Policies\ClaudeCode\Settings`. On macOS, a managed preferences profile appears as `per-user managed preferences` or `device-level managed preferences`. A file appears as its path, either a drop-in under `managed-settings.d` or `managed-settings.json` itself, for example `/Library/Application Support/ClaudeCode/managed-settings.json`. Claude Code places this label just before the text `Managed settings document could not be parsed as a JSON object`.